Longer tool input fragments with fewer mid-word breaks, starting as soon as Claude begins writing a parameter, are typical of fine-grained tool streaming on the Claude API. The comparison is with buffered streaming, which holds and validates each parameter value before releasing it. The client rebuilds the complete tool input by joining the pieces. A user-defined tool streams this way when streaming is enabled and the tool has `eager_input_streaming` set to `true`.